**Getting rid of a Plugin that syncs from a repository**

When a Plugin in a Claude Enterprise organization is synchronized from a repository, its removal happens in that repository: take the Plugin out of the repository. Sending an API deletion request for such a Plugin fails with HTTP status 400. The reason is a limit on the Plugins API call `DELETE /v1/organizations/plugins/{plugin_id}`, known as Delete Plugin, whose reach is confined to Plugins in a marketplace of the `manual` kind.